The `id` field on `BetaManagedAgentsDeleteSessionResource` is deprecated. This object is what the Claude API's beta Delete Session Resource endpoint returns after removing a resource from a Managed Agents session. Code should read `session_resource_id` instead. Moving from one field to the other changes no data, because `id` always has the same value as `session_resource_id`.